**Decision guide: what an existing Claude API customer should check before adopting Claude Models on Google Cloud (Anthropic managed)**

This platform offers the Anthropic-operated Claude API with Google credentials, Google Cloud IAM and Google Cloud Marketplace billing. A company that already has an Anthropic organization should know that setup creates a second, independent one. The questions below show what that affects.

**Do you rely on stored resources?** Files, skills, batches and Managed Agents resources remain in the old organization. They are not moved for you.

**Have you configured workspaces or Console settings?** Neither transfers. The workspace ID that the client uses has to come from the new organization.

**Do you already have a Zero Data Retention arrangement?** It covers the old organization and does not follow you to the new one.

**Are you in a beta restricted to selected organizations?** The new organization needs that same access before it can use the beta.

**Do your scripts automate administration?** Most of the Admin API is absent on this platform. The Claude Console is opened from the Google Cloud console, and `roles/claude.admin` is the only predefined role able to do so.

**Do your agents use MCP tunnels or pre-built self-hosted workers?** Managed Agents runs here, but without MCP tunnels. Self-hosted workers are code you write, and the standard procedures for environment keys and pre-built workers are not applicable.

Outside such documented exceptions, expect Claude API behavior: request bodies, streaming, responses and model IDs such as `claude-opus-5-6` are the same. The feature limits of Google's Vertex AI, a separate offering with its own `AnthropicVertex` client, are irrelevant to this decision.